When several credentials are present, the active or default profile on disk is used last. Ranked above it, from lowest to highest, are Amazon Bedrock (`ant` 2.15.0+), Microsoft Foundry (2.6.0+), Claude Platform on AWS, Claude Models on Google Cloud (Anthropic managed), and Workload Identity Federation env vars. Higher still is a profile named by `--profile` or `ANTHROPIC_PROFILE`, then `ANTHROPIC_AUTH_TOKEN` or `--auth-token-stdin`, with `ANTHROPIC_API_KEY` or `--api-key-stdin` on top. This is the first-match-wins credential order of the Anthropic CLI, `ant`; since 2.17.0, `--profile` bypasses those two key and token variables.